Handlebars expressions on the Celigo platform turn up in mappings, HTTP bodies, SQL, URIs, filters and file paths. A user who needs one written, or who has one that needs debugging, can get help from a command in the Celigo plugin for Claude that works from the helper catalog. That command is invoked as:

```
/celigo-handlebars
```